Message Batches API requests on Claude Platform can use prompt caching, the feature that lets the API resume from a prompt prefix it has already processed. The condition to remember is that cache hits in a batch are best-effort only. A cache hit means that a request reads an existing cache entry. Batch requests are asynchronous, and they can be processed concurrently and in any order, so two requests with an identical prefix do not necessarily share one cache entry in the way a developer might expect. The 1-hour cache can help raise the number of hits.